Subcommands are how the `ant` CLI organizes the Claude API. Each API resource has a matching subcommand, so the whole API is reachable from a terminal. The Messages API, for instance, is called with `ant messages create`. Three capabilities come with these subcommands: formatting of output, filtering of responses, and input read from files written in either YAML or JSON.